**The Claude Model Family and Its Classes**

Anthropic's article "Claude models explained: choosing the best model for your use case," dated July 24, 2026, describes the Claude model family as its lineup of AI models: Fable, Opus, Sonnet and Haiku. Each strikes a different balance among intelligence, speed and cost.

At the top of the range is Mythos, Anthropic's most capable model class, with frontier capabilities across domains. Anthropic says this class is especially capable at coding, at long-running agent tasks, and at solving problems that AI has not reliably handled before. One underlying model in this class ships in two packages. Claude Mythos is meant for trusted organizations doing dual-use cybersecurity and biology work, and only organizations under Project Glasswing can use it. Claude Fable carries additional safeguards that make the model safe for the general public. Limited data retention is required for both packages so that they can be used safely.

Opus is the powerful class for reasoning-intensive enterprise tasks. According to Anthropic, Opus models consistently rank among the leading models on key industry benchmarks, such as GDPval-AA for knowledge work and Terminal-Bench 2.1 for agentic coding.

Sonnet is the versatile class for everyday tasks. Its balance of performance, cost and speed covers the widest set of general-purpose use cases, including high-volume sub-agents in multi-agent orchestration setups. For high-frequency customer-facing workloads, Anthropic says Sonnet is often the best choice.

Haiku is the class with the lowest cost and the highest speed. Anthropic designs Haiku models for high-frequency workloads in which latency and cost matter.